**`_meta.ui` holding only `visibility` (TypeScript Agent SDK)**

A `_meta.ui` that contains only `visibility`, on a tool for which the MCP server declared `ui.resourceUri`, signals that the server's `ui` object failed one of Claude Code's checks. This applies to `McpServerStatus` tool entries in Agent SDK v0.3.280 or later. To find the cause, compare the `_meta` in the server's `tools/list` response with the checks: `resourceUri` must start with `ui://`, `visibility` may list only `"model"` and `"app"`, and the object must be at most 4,096 characters as JSON.